An airline's rebooking assistant runs on Priority Tier of the Claude API. Its developer wants an alert before the Priority Tier allowance runs low in a storm, but the monitor so far only reads headers starting with `anthropic-ratelimit-`.

Priority Tier has six headers of its own, three for input tokens and three for output tokens:

```
anthropic-priority-input-tokens-limit
anthropic-priority-input-tokens-remaining
anthropic-priority-input-tokens-reset
anthropic-priority-output-tokens-limit
anthropic-priority-output-tokens-remaining
anthropic-priority-output-tokens-reset
```

The two `-limit` values are the maximum Priority Tier tokens allowed within any rate limit period. The `-remaining` values count the tokens left before rate limiting, rounded to the nearest thousand, so alert thresholds should tolerate that imprecision. The `-reset` values are RFC 3339 times at which the limit is fully replenished. All six are Priority Tier only, so a monitor shared with other traffic shouldn't depend on them there.